A new analyst at a logistics firm notices that the company database has many tables and no agreed account of how they fit together or what each measure means. He wants Claude to work from the company's shared understanding of the data.

The Motley AI plugin supplies that understanding as a governed semantic layer over a connected business database. The layer has three parts: shared metric definitions, dimensions and table relationships. Once the firm's database is connected to Motley, Claude has those three parts to work with, and the Motley AI listing says Claude answers questions with those definitions.

For the analyst, this means that the meaning of a measure and the way tables relate come from the layer his organization maintains in Motley. A Motley account is required to use it.